# Three kinds of Driver entry compared

In Anthropic's anthropics/financial-services repository, the variance-commentary skill of the month-end-closer plugin has Claude fill in a Driver for each line it comments on. The Driver is a single sentence that explains the line's movement from underlying activity. Three possible entries show what the skill accepts and what it rejects. The first two are the skill's own illustrative example.

| Entry | What it does | Treatment |
|---|---|---|
| "Cloud spend increased $1.2M (18%)." | Restates what the number did | Rejected |
| "Cloud spend up $1.2M on incremental GPU reservations for the May launch" | Says why the line moved | Preferred |
| "driver unclear — flag for controller" | Reports that the data does not show a clear cause | Used when the driver isn't clear from the data |

The first two entries describe the same $1.2M movement. The rejected one gives only an amount and a percentage. The preferred one names the activity that caused the change, namely additional GPU reservations tied to a launch. The skill states the principle this way: a driver explains *why*, not *what*.

Getting from the first entry to the second takes evidence. The skill directs Claude to the internal-gl MCP, the connection through which it looks at the activity behind a line. The kinds of activity it names are the journal-source breakdown, vendor mix, headcount delta and volume × rate.

The third entry covers the case where that look at the activity yields no clear explanation. The skill then has Claude flag the line for the controller using those exact words, rather than make up a cause.